# Briefing: What Counts as Evidence for a New Connector

**Subject:** testing rules in the `custom-connector` skill of Anthropic's Claude for Manufacturing plugin.

**The test.** Step 10 uses the customer's own data. Claude pulls actual records, shows them back, and asks whether anything expected is missing. That question exists to catch a field that quietly went unmapped. The skill dismisses vendor example payloads as proof of anything, because customized fields are the norm in manufacturing.

**Effect on the mapping.** Each row of the field mapping carries a status. It reads *proposed* until evidence from the customer's instance exists, and it becomes *confirmed* only after Step 10. The row also retains the source field, original value and unit, proposed destination, required transform, confirming owner role and open question.

**How results are worded.** A blanket "verified" is not allowed. The status line reads *validated for \<scope\>* and lists what remains open. Four kinds of check are recorded separately:

1. fields an admin confirmed;
2. records sampled and compared, with how many;
3. transforms checked;
4. completeness reconciled against an independent count from the source system itself.

**Two limits to keep in mind.** A row count that agrees with the export's own manifest shows only that the file is internally consistent; it does not show that the source query returned everything. Checking five records verifies those five and not every mapping.

**An open item that lowers confidence.** Job hours may be measured (clock-in, MES) or may be posted standards backflushed on completion. Until their basis and system of record are confirmed, they carry `actuals_confidence` low and the `confidence_reason` "hours basis unconfirmed: measured or backflushed not known." Discovery and mapping continue, and the confirmation is named as the prerequisite for offering the hours to `quote-build` as actuals.